Freeing engineers to concentrate on architecture and strategy is the purpose of a shift that Anthropic forecast for 2026. Implementation details would be handled by long-running systems of AI agents, increasingly orchestrated by engineers who, just a few years before, had written every line of code themselves. The prediction comes from Anthropic's 2026 Agentic Coding Trends Report.